After moving an application to one of Claude's latest models, a team may want to know how to tune its prompts for that model in particular. Anthropic keeps such model-specific tuning guidance on the Claude Platform documentation site and recommends starting there. The address is https://platform.claude.com/docs/en/build-with-claude/prompt-engineering/claude-prompting-best-practices, and the page found at it is called "Prompting best practices".